**Advisor shutoff dates for Claude subscriptions and Console accounts**

The advisor in Claude Code, a deprecated tool through which Claude consults a second, typically stronger model, turns off on January 5, 2027 UTC for Claude subscriptions and Anthropic Console accounts. One group has a later date: Enterprise organizations billed through AWS Marketplace keep the advisor until January 20, 2027 UTC. Continuing to use it afterward requires setting the `CLAUDE_CODE_ENABLE_DEPRECATED_ADVISOR` environment variable to `1` on Claude Code v2.1.353 or later.